Phrases such as "retune my calibration", "edit my framework", "update my profile", "change my [thing]" and plain "customize" all signal a wish to adjust a product counsel practice profile. In Anthropic's claude-for-legal repository on GitHub, these are the triggers listed in the description of `/product-legal:customize`, a skill of the product-legal plugin. For the argument, a user can name a part of the profile or describe the change in their own words.